**Questions and answers: Claude Code OpenTelemetry variables that seem to do nothing**

*I set `OTEL_LOG_MANAGED_SETTINGS=1` in project settings. Why did the events not change?*
A value in project or local settings doesn't enable it. Move it to the shell, user settings, or managed settings, and run Claude Code v2.1.274 or later. Once on, it adds two things to `managed_settings_resolved` log events: the managed settings in redacted form, and a SHA-256 digest of the settings as they were before redaction. It is disabled by default.

*Why is tool content missing from `tool.output`?*
That span event includes tool content only with `OTEL_LOG_TOOL_CONTENT=1`, which defaults to off to protect sensitive data and requires tracing. It belongs in the shell, user settings, or managed settings, since project and local settings count only for off values. Span attributes follow separate gates.

*`OTEL_LOG_TOOL_DETAILS` is `0`, so why do MCP server names still appear?*
Certain span attributes, such as `tool_name`, carry MCP server and tool names regardless. The value `0` hides third-party plugin and skill names that can otherwise appear when the variable is unset. The value `1` adds tool input arguments, MCP server names, user-authored workflow names, and raw tool error strings to traces and logs. Project and local settings are ignored except for off values.

*I raised `CLAUDE_CODE_OTEL_CONTENT_MAX_LENGTH`, but content is still cut short.*
Since v2.1.214, Claude Code uses whichever is smaller, that variable or the OpenTelemetry SDK's `OTEL_ATTRIBUTE_VALUE_LENGTH_LIMIT`, so the truncation marker fits within the SDK limit. Check `OTEL_LOGRECORD_ATTRIBUTE_VALUE_LENGTH_LIMIT` and `OTEL_SPAN_ATTRIBUTE_VALUE_LENGTH_LIMIT` too, because the lowest value set applies to every signal.

*I edited the settings file mid-session and nothing happened.*
OpenTelemetry monitoring keeps its startup values until you relaunch `claude`.